**Q: A resource my agent created in the Long-Horizon Coding Agent Demo deployed under a name like `projects-table`, and now I get permission errors at runtime. What's going on?**

A: The name is missing its prefix. In the archived anthropics/riv2025-long-horizon-coding-agent-demo project, every generated AWS resource must start with `canopy-`, after Canopy, the app the agent builds. The IAM policies are scoped to `canopy-*`, so anything without the prefix gets permission errors at runtime.

Names that follow the rule include `canopy-projects-table` and `canopy-create-project`. The CDK stack carries the same prefix and is named `canopy-app-stack`.